Before any binder backbones can be generated, the target construct has to be trimmed and a site chosen, with a record of which residues were picked and the reasons. Claude Code does this on the CPU from the target's FASTA sequence, its public structures and any alignment the user has built, and it writes the record to `target/README.md`. Cluster users then place `target/` and `TOOLS.md` on the work volume. The binder-gauntlet step catalogue (anthropics/life-sciences) numbers this as step 0, target preparation.